**`claude_survey_created`, `claude_survey_closed` and `claude_survey_deleted`**

These three Compliance API activity types record what organization admins do with in-app surveys. `claude_survey_created` means an admin launched a survey to its chosen audience, opening it immediately or at a scheduled start time. `claude_survey_closed` means an admin closed a survey before its end date, ending the collection of responses. `claude_survey_deleted` means an admin permanently deleted a closed survey together with every response collected for it. No event is recorded for a survey that reaches its end date.